**Comparing `--report`, `--add` and `--update` in the ip-legal portfolio skill**

Three modes of the portfolio skill in Anthropic's claude-for-legal repository (ip-legal plugin) work with the register file `portfolio.yaml`.

| | `--report` | `--add` | `--update` |
|---|---|---|---|
| Mode | 2 | 3 | 4 |
| Purpose | List deadlines | Add a single asset interactively | Record filings or payments, among other updates |

**Reporting** needs no confirmation gate, and the same holds for status refresh and surfacing upcoming deadlines. It has fixed text requirements. The skill tells Claude to prepend the work-product header from the Outputs section of `~/.claude/plugins/config/claude-for-legal/ip-legal/CLAUDE.md` and to finish with: "Computed from portfolio register. Verify each deadline against the USPTO/WIPO/registry of record before filing or paying." A dashboard is offered on request or when more than about 10 assets are listed, covering counts by status (live / in grace / lapsed / pending), a deadline timeline, and a sortable table of jurisdiction, type and next-action date.

**Adding** is an interview of ten items: type (trademark, patent, copyright, design or domain), jurisdiction, mark or title, record owner, key dates (filing, registration, grant, priority, expiration), numbers, classes or claims count, any docket ID in the IP management system, outside counsel or foreign associate, and business owner.

**Updating** carries the consequential-action gate. Before recording a maintenance filing or fee payment, Claude checks `## Who's using this` in the same CLAUDE.md. A user whose Role is Non-lawyer is asked whether the filing was confirmed with the attorney or foreign associate who made it, or with USPTO TSDR, WIPO Madrid Monitor or the relevant registry. Only an explicit yes allows a deadline's `status` to become `filed` past that gate.